"That whole area is for enterprise customers, so skip it," a reviewer writes on a pull request for a birdwatching app's cost tracker. The app's company has an ordinary Claude Console organization, and the Python code uses `client.beta.organization.analytics.cost`.

The reviewer is half right, because two separate APIs share the `.analytics` accessor under `client.beta.organization`. One is the Claude Enterprise Analytics API, which is for Claude Enterprise organizations; they call it with a scoped key that the primary owner creates in claude.ai, not an `sk-ant-admin` key. The other is the Usage and Cost Analytics API, found at `.analytics.usage` and `.analytics.cost`, which serves Console and Claude Enterprise organizations alike.

The cost tracker calls `.analytics.cost`, so it belongs to the second API and suits a Console organization. The part of the path after `.analytics` is what tells the reviewer which API the code is using.